**SDK-specific callbacks of the refusal fallback middleware**

`onError` and `onFallback` are options of the Claude SDKs' beta refusal fallback middleware, each found in one language.

| | `onError` | `onFallback` |
| --- | --- | --- |
| SDK | TypeScript | PHP |
| Called | When a streamed refusal reaches your code | Before each retry |
| Provides | `kind`: `no_credit_token`, `chain_exhausted` or `request_failed` | The refused message, the entry and its index |
| Default | Logs the error | None |